A finance lead at a small company is ready to accept a settlement in a customer dispute. She is not a lawyer, has not yet spoken to one, and does not know what to bring to that meeting.

The `matter-update` skill in the litigation-legal plugin of anthropics/claude-for-legal covers this case. When a user whose role is Non-lawyer says the acceptance has not been reviewed with an attorney, Claude is told to generate a one-page brief to take to one. The brief covers the matter; the proposed settlement terms (dollar, structural, release scope, confidentiality, non-disparagement); the exposure at stake; the authority ladder status, drawn from the settlement authority in the plugin's `CLAUDE.md`; what could go wrong; and what to ask the attorney before accepting. The acceptance is not logged without an explicit yes.